Dmitri breaks his Claude Code extension with a bad edit and assumes the previous working copy is still active while he repairs it. Then he notices that its behavior is gone completely.

The extension is a mod, and the line reporting the failure starts with its name, then `hooks module did not load:` and a reason. The ending of that reason matters. When it ends with `; the version loaded before is unloaded`, no version of the mod is running now.

Dmitri first fixes the error that the reason names. Then, inside the Claude Code session, he loads the mod again by running:

```text
/reload-plugins
```

A teammate who only installed the mod and didn't write it should ask the mod's author to fix the error.